Graduate students in a robotics lab want their Claude Managed Agents assistant to discuss results while long simulations run. One of them copies the call below into a lab machine's aging Python setup and finds that the installed SDK has no such option. The `ant` CLI on the same machine lacks it too.

```python
session = client.beta.sessions.create(
    agent=AGENT_ID,
    environment_id=ENVIRONMENT_ID,
    async_tools={"type": "enabled"},
)
```

The call is right and the tooling is old. The `async_tools` field turns on async tools, which let the agent keep working while tool calls run, and older versions of the SDKs and the `ant` CLI don't have it. The fix is the latest version.

The side that serves the simulation calls matters as well. If `EnvironmentWorker` or the session tool runner handles them, it has to be updated before the lab creates sessions with async tools.